Planning to re-provision a Claude Platform MCP tunnel (research preview) on Docker Compose means deciding what to keep at teardown. `docker-compose.yaml` and the `config/` directory are free of secrets and can stay. Certificates, private keys and, for programmatic setups, the token file `data/tunnel-token` all sit under `data/`, which `sudo rm -rf data` removes. A manual setup keeps its tunnel token in the shell environment instead of that file.